Moving a prototype into production exposed a gap at a solar-installation startup. On a laptop in Claude Code, the packaged quoting workflow called an address-geocoding web service. On the company's server, using the Claude API, the call never gets through.

The workflow is an Agent Skill, a package of instructions and scripts that Claude uses when relevant. On the Claude API, Skills have no network access: they cannot make external API calls or reach the internet. Claude Code gives the same Skill full network access, like any other program on the user's computer, which explains the laptop result. For the Claude API version, the server can perform the geocoding lookup itself and put the coordinates in the request, leaving the Skill to build the quote. Skills that fetch from external URLs also carry particular risk, since fetched content might contain malicious instructions.